**Submissions in weeks instead of quarters**

A submission that once took quarters could be prepared in weeks when a regulatory team works with AI assistants that understand CFR, ICH guidelines and global requirements. In the same projected future, protocol questions and safety signals reaching clinical operations get resolved in near real time. Anthropic sets out both scenarios as a six-month vision, not as reported results, in its Enterprise AI Transformation Guide for Life Sciences.